`AgentCreateParams.builder()` in the Anthropic Java SDK receives a matched pair of calls when an agent in Claude Managed Agents (beta) is to use an MCP server. `.addMcpServer(...)` declares the server under a name and gives its URL. `.addTool(...)` then adds an MCP toolset that points back to the server by repeating that name in `mcpServerName`.

```java
.addMcpServer(BetaManagedAgentsUrlMcpServerParams.builder()
    .name("github")
    .url("https://api.githubcopilot.com/mcp/")
    .build())
.addTool(BetaManagedAgentsMcpToolsetParams.builder()
    .mcpServerName("github")
    .build())
```

Neither call carries authentication, which goes in a vault attached to the session.